When a finished slide needs one more supporting fact, the rest of the slide should stay as it is, and the presenter will want to know where the new fact came from. Selecting the slide and describing the fact, such as how AI is reducing fraud losses for neobanks, produces a single new bullet in the right text box, formatted like the existing content, along with a statement of the data's source. Claude for PowerPoint makes this kind of addition.